A custom tool call, announced by `BetaManagedAgentsAgentCustomToolUseEvent` in Claude Managed Agents on Amazon Bedrock (beta), can be closed by the server before the client answers, for example at an interrupt. This is possible whether or not `evaluated_permission` is present. A result for that event's id, one the client never sent, then shows up on the thread that made the call. The call is over: the client does not start the tool, stops it if it is running, and sends nothing more for that id.